**We have a pile of old files in `.claude/commands/`. I heard skills replaced them, so do we have to migrate before using the Claude Agent SDK?**

No, your existing custom command files keep working. They are flat Markdown files whose filenames become command names. A file at `.claude/commands/deploy.md` creates `/deploy`, and it works the same way as a skill at `.claude/skills/deploy/SKILL.md` would. You run it by starting your prompt string with `/deploy`.

What you heard is partly right: command files are the older form, and skills are their recommended successor. A skill is a directory containing a `SKILL.md` file with YAML frontmatter and Markdown content. Write new ones as skills, and leave the current command files in place until you choose to convert them.